**How to Use Message Threads in Your Own Claude API Requests**

Message threads let a multi-turn application send only its new messages on each turn after the first. The feature is in public beta. These steps cover what a developer needs to set it up.

1. Confirm that your platform offers it. The public beta covers the Claude API, Claude Platform on AWS, Claude Models on Google Cloud (Anthropic managed), and Claude in Microsoft Foundry.

2. Opt in. Add the `thread` parameter to your requests, and send the beta header `message-threads-2026-08-12`. Both are needed to use message threads in your own requests.

3. Start the thread. Your first request includes the whole conversation, and that request is what creates the thread.

4. Keep the ID of each response you receive. The next request refers back to it.

5. Continue with small requests. From the second request onward, send just the new messages together with the ID of the previous response.

6. Watch the gap between turns. A thread expires 5 minutes after its last request, so the clock runs from the most recent request and not from the moment the thread began. Separately, a thread is deleted within 1 hour of its last use.